`Claude Code didn't send your claude.ai login` is the opening of a message printed by Claude Code versions before v2.1.315. On those versions, a refused prompt or file upload produced this one message. From v2.1.315, a refusal in which the claude.ai login isn't sent is reported as `Your organization's settings need an update`, `Couldn't load your organization's settings`, or `Restart Claude Code to finish signing in`, each with its own fix.